**Claude Opus 5 thinks even though I never asked it to**

*I always understood that extended thinking stays off unless you add a `thinking` field. That's how my Opus 4.8 code behaved. Why is Claude Opus 5 thinking when my body has no such field?*

The default changed. On Opus 4.8 and Opus 4.7, a Messages API request without `"thinking"` ran with no thinking at all. Claude Opus 5 has thinking on by default: leaving the field out runs adaptive thinking, exactly as if you had sent this:

```json
"thinking": {"type": "adaptive"}
```

An unchanged request body thus behaves differently across those versions. To run Claude Opus 5 without thinking, send `{"type": "disabled"}` explicitly, which that model accepts only at effort `high` or lower.